**Q: Docker Compose, rolling back self-hosted Claude Managed Agents. Will `CMA_SANDBOX_WORKSPACE_KEEP` break an old release that never had idle cleanup?**

It won't. The value `0` is safe on a release without idle cleanup, the feature that deletes an idle session's `/workspace` files. Record whatever value the new `.env` has, then put this line in the old `.env` and the new one:

```bash
CMA_SANDBOX_WORKSPACE_KEEP=0
```

Where the line doesn't exist, add it, since the default limit is 7 days. Your terminal needs attention as well, because a value set there takes precedence over the `0` in `.env`. Clear it before you redeploy:

```bash
unset CMA_SANDBOX_WORKSPACE_KEEP
```